Parallel Claude Code sessions working on different tasks can step on each other's edits if they share one checkout. The fix is a separate checkout per session, and how you get it depends on where the session runs. Anthropic-hosted cloud sessions each receive their own checkout. The desktop app creates a worktree (a fresh checkout) once its **Worktree** option is on. From a shell, the `-w` flag does it, as in `claude -w feature-auth`, which opens the session in a new worktree.